**`CLAUDE_CODE_DISABLE_MCP_TASK_BACKGROUND`**

Setting `CLAUDE_CODE_DISABLE_MCP_TASK_BACKGROUND` to `1` makes Claude wait for the result of an MCP task, a long job on a Model Context Protocol server, in an interactive Claude Code terminal session. It can go in the `env` block of `settings.json`:

```json
{
  "env": {
    "CLAUDE_CODE_DISABLE_MCP_TASK_BACKGROUND": "1"
  }
}
```

While automatic backgrounding is on, the call still moves to a background task after two minutes by default. Stay in the session until the call ends, because exiting or backgrounding the session loses its result.